**Questions and answers: FullEnrich and the people whose details it returns**

*What is FullEnrich, and what information can it return about a person?*
FullEnrich is a plugin listed in the Claude marketplace. Its users find business-to-business contacts and companies, add work emails and phone numbers to selected contacts, and export the output in CSV or JSON format. Personal mobile numbers associated with business professionals can appear among the phone results.

*Where does the data for its search services come from?*
Search and Reverse Email Lookup draw on professional profile data that FullEnrich obtains from data providers.

*What role does FullEnrich claim for those two services?*
FullEnrich states that it is an independent controller for Search and Reverse Email Lookup, and that it relies on legitimate interests under the General Data Protection Regulation (GDPR). Its Privacy Policy, at https://fullenrich.com/privacy-policy, describes this. The customers who receive results stay responsible for using them lawfully.

*How can an individual opt out or ask for deletion?*
There are two routes: the Do Not Sell My Information page at https://fullenrich.com/optout, or a message to support@fullenrich.com.

*Is an account needed to make that request?*
No. An individual does not need a FullEnrich customer account to request opt-out or deletion.

*Who deals with the request?*
FullEnrich says that it handles requests directly and that, in response to a deletion request, it removes the personal data it holds.